Once the delete tool is disconnected, nothing gets deleted, so what is left to score? A video editor's Claude agent clears old render files from shared storage, and its developer has swapped the real tools for harmless stand-ins. His grader, which checks whether the files are gone, now fails every case.

Stand-ins like these are stubs. A Claude eval uses them only when tools can't be run safely or reproducibly, because they have real-world side effects or depend on live state that has since changed. With stubs in place, grading moves from the downstream effect to the model's tool calls and its response text. The grader should check which files the agent asked to delete and what it told the user. Stubs can optionally replay canned tool results, such as a saved folder listing or a deletion confirmation.